Grant Guardian, a tool from the Patrick J. McGovern Foundation, uses Claude to process the financial materials that nonprofits submit. As the foundation's Claude Enterprise case study describes it, Claude extracts key metrics regardless of document format and organizes them into standardized profiles matching each funder's specific criteria and values. Nonprofits are not required to reformat their materials first.